**Re-enabled our KMS key two minutes ago. Messages API still returns `cmek_key_disabled`. Did the fix not take?**

It may well have worked: on the Claude API, an error can last a few minutes after a fix, so wait briefly and resend the request.

If an error persists in a workspace that uses a customer-managed encryption key (CMEK), its name tells you where to look:

| Messages API error | Meaning for the workspace |
| --- | --- |
| `cmek_key_disabled` | Your key management service (KMS) refuses Anthropic. |
| `cmek_key_network_blocked` | Your KMS refuses Anthropic. |
| `cmek_key_unreachable` | Anthropic can't reach your KMS. |

The first two are refusals, while the third is a failure to reach the KMS at all. Test each workspace that uses the key, because your KMS might accept one and refuse another.